The Check server, which connects Claude to the Check Payroll API, shows a run of tools starting with `create_` in its Claude marketplace listing. They include:

```
create_bank_account
create_benefit
create_communication
create_company
create_company_benefit
create_company_group
create_company_provided_document
create_component
create_contractor
```

The names span companies and company groups, contractors, bank accounts, benefits, communications, documents and components. The server has over 270 tools in total, according to the same listing.